**Claude clicked a link and left the allowlist**

Your allowlist names `example.com`, Claude opens a page there, and one click takes the browser to an unlisted site. A submitted form, a redirect, or an embedded image or script can contact unlisted hosts in the same way. Egress rules on the browser's container are what block them. The allowlist didn't act because of where it lives: in the browser toolset (beta, Python and TypeScript SDKs), only the URL given to `navigate` is handed to `url_policy` (TypeScript: `urlPolicy`).